**Could a borrowed template or the wrong region break the verify role check?**

A colleague passed me their EFS setup file. **Test setup** says "Anthropic could not assume the verify role", though my roles don't have fixed names like `anthropic-efs-ingest`.

**Answer:** Either could. For Enterprise Frontier Safeguards (EFS, in beta) customer-owned storage, when roles aren't fixed-name or the bucket passed before, confirm that your AWS setup completed with the **Connect storage** dialog's file or values. Confirm too that the AWS account ID and region you entered match the deployment; changing either means deleting the storage destination and connecting a new one. A file copied from elsewhere can create role names that the test can't find. Since you used one, delete the storage destination, connect a new one with a new bucket name, and use the dialog's file.